**Q: What's the model ID for Sonnet 5, and how did Anthropic pitch it?**

The model ID for Claude Sonnet 5 is `claude-sonnet-5`. That string is the identifier for the model, while "Claude Sonnet 5" is its product name.

Anthropic's changelog announced it as "the most agentic Sonnet model yet." The comparison in that phrase is with the earlier models in the Sonnet line, as of the announcement. Anthropic supported the description by citing substantial gains over Claude Sonnet 4.6 in reasoning, tool use, coding, and knowledge work, and by saying that Sonnet 5 performs close to Claude Opus 4.8 at a lower price.